Any business user whose work involves contracts, or the data held in contracts, falls within the audience that Juro names for its Claude integration. The stated criterion is the need to work with contracts or contract data. The integration built for these users is Juro's MCP server, which appears in the Claude marketplace under the name Juro contracts.